**Print mode and automation in early Claude Code**

Claude Code has a non-interactive mode, called print mode, that is started with `-p` or `--print`. Several early releases shaped how other programs read its output and how it authenticates.

Streaming came first. Version 0.2.66 allowed print mode to stream its output through an output-format option:

```bash
claude -p --output-format=stream-json
```

The shape of the JSON changed in version 0.2.117. From that release, `--print` JSON output returns nested message objects. Anthropic marked this as a breaking change and made it for forward compatibility as new metadata fields are introduced. Version 0.2.117 also brought `--debug` mode and `settings.cleanupPeriodDays`.

Sub-tasks followed two steps. In version 0.2.74 the Task tool gained the ability to perform writes and run bash commands. In version 1.0.17, `-p` mode began emitting messages from sub-tasks, and a program reading the output can recognize them by looking for the `parent_tool_use_id` property.

Credentials form the last thread. Version 0.2.74 added support for refreshing dynamically generated API keys through `apiKeyHelper`, with a TTL (time to live) of 5 minutes. The environment variable `CLAUDE_CODE_API_KEY_HELPER_TTL_MS` was introduced later, in 0.2.117.

A parser written against 0.2.66 therefore has two later changes to account for: nested message objects since 0.2.117 and sub-task messages since 1.0.17.